The beta of Claude Managed Agents, the feature that swaps hand-written agent loops for managed infrastructure, is identified by the header value `managed-agents-2026-04-01`. Four platforms carry it, each with beta status: the Claude API, Amazon Bedrock, Claude Platform on AWS, and Claude Models on Google Cloud (Anthropic managed). Amazon Bedrock differs from the others in one respect: some of the general migration guidance doesn't apply there as written.